**First week with the Claude API, so bear with me. I want to try Claude Opus 5.6, but I need the exact name to put in my request, and my manager wants to know the cost. Where do I look?**

Both answers are on Anthropic's Claude Opus 5.6 overview page: platform.claude.com/docs/en/models/opus-5-6/overview. The exact name you're after is called the model ID, the identifier for the model in API requests. The overview documents the model IDs for Claude Opus 5.6 along with its limits and its prices, so one page covers your request setup and your manager's cost question.

Two neighboring pages serve different needs. "What's new in Claude Opus 5.6" describes changes from Claude Opus 5.5, and the Claude Opus 5.6 migration guide explains what to change in existing code.